To tell an advisor briefly how a household compares with its reference without passing judgment, a drift analysis begins with three or four sentences covering the overall position and the one or two most important differences. The wording is limited to within or outside the reference, or "no stated reference on file"; good, bad, suitability calls and claims unsupported by the tables are ruled out. The reference appears in sentence one under its drift-table label, and any draft rebalance plan is noted in a clause that names only its sleeves. This is the Executive Summary of the drift-analysis template in the portfolio-rebalance-review skill of Anthropic's Claude for Financial Advisors.